Hana runs a media archive on AWS and reaches Claude through Amazon Bedrock with a Python script from mid-2025, built on version 0.55.0 of the Anthropic Python SDK. She wrote a small helper that looks up which AWS location the script runs in, and she would like to sign in with a single key.

Later releases of the Anthropic Python SDK cover both wishes. Version 0.56.0 (2025-07-01) began inferring the AWS Region automatically for Bedrock, which is the job her helper does. Version 0.88.0 (2026-04-01) added Bedrock API key authentication. A further addition, the Bedrock Mantle client, was created in version 0.91.0 (2026-04-07). Hana needs at least 0.88.0 for Region inference together with API key authentication, and at least 0.91.0 if her team decides to use the Mantle client.